**Plugins API: what it does not do with marketplaces**

The Plugins API, a beta part of the Claude API for Claude Enterprise organizations, can list plugin marketplaces through `GET /v1/organizations/plugin_marketplaces`, but it does not manage their lifecycle. A plugin marketplace, the container that Plugins live in, is created in claude.ai. Connecting a marketplace to a repository also happens in claude.ai, and so does deleting one. None of those three actions is performed through the Plugins API.